A major decision may have been made in a Slack channel that the reader did not think to list. A newsletter prompt for Claude can allow for this by pairing specific channel names with an open-ended instruction. The user might list #leadership, #product-updates and #company-announcements, then ask Claude to also include any other channel where major decisions took place. With the Slack connector turned on, both the named and the unnamed channels can feed the company digest.